# Credentials for Get Project Tag Key

Get Project Tag Key (`GET /v1/organizations/apps/project_tag_keys/{project_tag_key_id}`) in the Claude API accepts an organization-level Admin API key that carries the `read:project_tags` scope. Both properties matter: the key is an Admin API key at the organization level, and it has that scope. The endpoint reads one tag key that the organization defined in claude.ai, and it sits within the Admin API for project tags, a beta offered to eligible Claude Enterprise organizations.